**Q: Where does the Zoom plugin's upgrade process get its list of SDK releases, and what if I can't find the feed?**

The SDK Upgrade Workflow in the partner-built Zoom plugin (anthropics/knowledge-work-plugins) names https://developers.zoom.us/changelog/ as its canonical source. You filter that changelog by product and platform, a combination the workflow calls a lane, and then find the RSS link for the filtered lane. Only that feed is used to collect releases.

When feed discovery is unclear, the workflow gives a fallback. Open the filtered changelog page and locate the RSS icon or link there. Then confirm that the feed's entries match the same product/platform lane you are upgrading, such as Video SDK iOS.